Loading relevant context automatically was the purpose of the custom commands that Brex teams wrote for Claude Code, Anthropic's agentic coding solution, a practice that Anthropic's October 30, 2025 article labels Context-Aware Commands. One of them gathers three things before it runs: the git status, the recent changes, and information on related pull requests. Brex's name for that command is:

```
/submit-pr
```